**Four questions developers ask about effort on Claude Opus 4.7**

In the Messages API of Claude Platform, `output_config.effort` controls how many tokens Claude spends on a response. These answers apply to Claude Opus 4.7.

*When are the cheaper levels enough?* `low` is efficient and works best on short tasks with a narrow scope. If the task has several sections, such as a report with a summary, a risk list and a timeline, include an explicit checklist in the prompt. `medium` fits the average workflow that needs good results at lower cost. `high` serves advanced use cases, and it often gives the best balance between quality and token efficiency.

*Why did my `medium` setting do more on Claude Opus 4.6?* Claude Opus 4.7 follows the effort level more strictly than Claude Opus 4.6, and the gap is largest at `low` and `medium`. At lower levels, Claude Opus 4.7 does what was asked and doesn't go beyond the request.

*Should I rewrite my prompt when the reasoning looks shallow?* Change the setting first. For shallow reasoning on a complex problem, raising effort is the recommended fix on Claude Opus 4.7, ahead of prompting around it. When a latency requirement keeps effort low, add a targeted instruction, for example: "This task involves multistep reasoning. Think carefully before responding."

*Is `max` the safe choice when quality matters?* It usually isn't. On Claude Opus 4.7, `max` is reserved for frontier problems. For most workloads it costs significantly more and improves quality by a relatively small amount. On some structured-output tasks, and on some tasks that are less sensitive to intelligence, it can make the model overthink.